# Worked example: a video session on a plain HTML page

Suppose a developer wants a working video call on a single web page, using the Zoom Video SDK UI Toolkit, Zoom's set of pre-built video chat components, loaded from a CDN (content delivery network). The page needs the 2.3.5 stylesheet, the 2.3.5 script and an empty element to hold the session.

```html
<link rel="stylesheet" href="https://source.zoom.us/uitoolkit/2.3.5/videosdk-zoom-ui-toolkit.css" />
<script src="https://source.zoom.us/uitoolkit/2.3.5/videosdk-zoom-ui-toolkit.min.umd.js"></script>
<div id="sessionContainer"></div>
<script>
  const uitoolkit = window.UIToolkit;
  const config = {
    videoSDKJWT: "your-jwt-token",
    sessionName: "SessionA",
    userName: "UserA",
    sessionPasscode: "abc123",
    featuresOptions: {
      preview: true,
      video: true,
      audio: true,
      share: true,
      chat: true,
      users: true,
      settings: true,
      leave: true,
    },
  };
  const sessionContainer = document.getElementById("sessionContainer");
  uitoolkit.joinSession(sessionContainer, config);
</script>
```

Once the script has loaded, the toolkit is reachable as `window.UIToolkit`. The call to `joinSession` takes two arguments, the container element and a config object. That config has five fields: `videoSDKJWT` for the token, `sessionName`, `userName`, `sessionPasscode` and `featuresOptions`.

The last field is where components are toggled on or off, one key per component. Here `preview` offers device selection and virtual background before the session, `video` is the layout for sending and receiving, and `audio` adds the audio button and controls. Screen sharing comes from `share`, in-session chat from `chat` and the participant list from `users`. The `settings` component covers device configuration, virtual background and stats, and `leave` is the button for leaving or ending the session. Adding `viewMode` would bring grid and speaker view options. None of these nine components requires a paid plan.

To end the session from code, the page passes the same container to `uitoolkit.closeSession(sessionContainer)`.